**`CLAUDE_CODE_ENABLE_FEEDBACK_SURVEY_FOR_OTEL`**

`CLAUDE_CODE_ENABLE_FEEDBACK_SURVEY_FOR_OTEL` re-enables the session quality survey in Claude Code. It is intended for enterprises that capture the survey responses through OpenTelemetry, abbreviated OTEL in the variable's name. Claude Code 2.1.136, which was released on May 8, 2026, added it.